**Q: Smartsheet's prompt caching win was purely about cost, right? I don't recall any speed benefit.**

It covered both. Smartsheet reported that prompt caching across its Claude API integration reduced operational costs by 60% and also improved response latency by 20%.

The company gave two cache hit rates, meaning how often cached content was reused. The rate reached 70% overall and 90% on follow-up queries. These figures are Smartsheet's own results for its API integration, as reported in Anthropic's Smartsheet case study, and they describe that company's workload rather than a rate that every deployment should expect.